The monthly recap in Claude, the Reflect page's usage summary on Free, Pro, Max and Ultra plans, is turned off by disabling **Generate memory from chats**. Turning the recap off doesn't affect your chat history. It also leaves in place any break reminders or quiet hours you have already set in **Settings > Wellbeing**, or **Settings > Time and focus** in the older Settings layout. The time you have Claude open is still recorded.